**How to onboard a developer with the Admin API (Python)**

These steps bring a new engineer into an Anthropic organization and give them a place in a workspace, using the Python SDK's `client.beta.organization` accessor with an Admin API key (`sk-ant-admin...`) in `ANTHROPIC_API_KEY`.

**1. Send the invite.** An invite takes an email address and the organization role the person should have.

```python
client.beta.organization.invites.create(email="user@example.com", role="developer")
```

**2. Find the person's user ID.** Adding someone to a workspace takes a user ID, so once they appear as a member, look them up by email. Each listed member exposes `id`, `email` and `role`. There is no need to write paging logic: the iterator pulls additional pages on its own, and `limit` only controls how many members come back per page.

```python
user_id = None
for user in client.beta.organization.users.list(limit=10):
    if user.email == "user@example.com":
        user_id = user.id
        break
```

**3. Create the workspace.** The returned object holds the new workspace's `id`.

```python
ws = client.beta.organization.workspaces.create(name="Production")
```

**4. Add the member to it.** The workspace ID is the first positional argument, followed by the user and the workspace role.

```python
client.beta.organization.workspaces.members.add(
    ws.id, user_id=user_id, workspace_role="workspace_developer"
)
```

Two separate role parameters appear in this flow. The invite uses `role="developer"`, while workspace membership uses `workspace_role="workspace_developer"`.